Gareth, a freelance web developer, hit his claude.ai usage limit and let Claude Code wait it out. Hours later he found that the wait had ended with his task still unfinished, and he wishes something had told him.

The `Notification` hook type `quota_auto_resume_disabled`, available in Claude Code v2.1.234 or later, fires when the wait for a usage limit ends without the task continuing. The causes are these: `autoContinueAtUsageLimit` was turned off or the reset moved more than 24 hours away during a wait Claude Code started on its own, the continued task kept hitting the limit, or the continuation was blocked before it reached the model.

```json
{
  "hooks": {
    "Notification": [
      {
        "matcher": "quota_auto_resume_disabled",
        "hooks": [
          { "type": "command", "command": "/path/to/wait-ended.sh" }
        ]
      }
    ]
  }
}
```

It stays silent when Gareth ends the wait himself by pressing `Esc` or `Ctrl+C`, or by picking **Don't continue automatically**.